Noor maintains an old Go command-line tool written against 0.2.0-beta.1 of Anthropic's client. She wants to plug in her own network client and switch server addresses without editing code. After she bumps the version, the build fails on names that no longer exist.

Both effects come from version 0.2.0-beta.4 of the Anthropic Go SDK (anthropic-sdk-go), a beta release dated 2025-05-18. It added support for custom HTTP clients and for reading the base URL from an environment variable, which are the two things she wants. It also added param struct overrides and an escape hatch to omit required param fields.

The build errors reflect its breaking changes. The release renamed the resp package, changed array variant names, union variant names and core function names, and reworked param subunions while deduplicating types. Noor has to update those references in her code to finish the upgrade.